**If I ask `/claude-api latency-optimize` "is fast mode worth it for us?", do I get a yes or a no?**

You get neither, because nothing has been measured yet. The first sentence tells you whether fast mode, a paid lever for cutting Claude API latency, is likely worth measuring on your code, and why. The answer draws on what your code and logs show, and it puts the cost beside the expected gain. It then names at most two other changes, such as fewer output tokens, so the paid option isn't the only one. A question leaves your files unchanged and starts no workflow. The reply closes with one offer to measure, with a price, and it raises your cost limit only if you accept.